# Worked example: recovering a chat after interruptions

A chat backend uses Message Threads, the beta feature of the Claude Messages API (header `message-threads-2026-08-12`) that stores a conversation briefly so that continue requests send only new messages. The organization has neither HIPAA readiness nor Inference hooks enabled, which matters because threads are not supported when either one is. The backend saves every turn in its own history.

**Interruption one: a dropped stream.** A continue request is streaming when the connection fails before `message_stop`. The backend sends the same continue request again and gets a 400 `thread_continue_in_flight`. In general, this code allows waiting for the other request and continuing from its `id`, or replaying. After a dropped stream, the backend replays: it sends its full history, with `system` and `tools`, under `"thread": {"type": "create"}`.

Had the retry returned `thread_already_continued`, the outcome would be the same. That code normally calls for continuing from the latest response `id`, but a client that never received the latest response replays.

**Interruption two: a long pause.** The user returns after ten minutes. A thread expires 5 minutes after its last request, so the continue request gets a 404 `thread_not_found`. The backend again builds a create request from the full conversation and carries on from the new response `id`.

**Cost of the rejected requests.** Each of these errors came back before the model ran, so the rejected requests used no tokens and changed nothing in the thread.